More than 170,000 GitHub stars, enough for a place among the top 50 projects of all time, was the figure a Claude customer case study gave for one EMEA software company's platform. Its users, from solo founders up to Fortune 100 companies, are technical teams who build, orchestrate and deploy AI workflows and agents using both a visual builder and custom code. The company is n8n, which the case study lists as medium-sized and as a user of the Claude Platform.